**Why `false` may not bring Claude Code's prompts back**

If Claude Code keeps denying calls instead of asking even though your own file says `false`, check the other places the value can come from. One `true` among user settings, managed settings, and `--settings` is enough, because `false` counts only as unset. A repository's settings aren't the cause, since they can't turn this on. The key to look for is `permissions.denyInsteadOfPrompting`, supported in v2.1.319 and later.